**Q: We have one service on an old Anthropic TypeScript SDK (pre-1.0) that uses Workload Identity Federation, yet it picked up a local profile. The `ant` CLI on the same machine didn't. Why the mismatch?**

Older SDK versions check those two sources in a different order. The `ant` CLI tries the Workload Identity Federation environment variables before the active or default profile on disk. Current Anthropic SDKs follow the same order as `ant`, minus the CLI's platform steps for Google Cloud, AWS, Microsoft Foundry and Amazon Bedrock. The TypeScript SDK before 1.0, the Python SDK before 2.0 and the PHP SDK before 1.0 try the active profile before federation. Pre-1.0 TypeScript also tries a `default` profile ahead of federation.